**Some spans have no token counts**

*Most of my Claude Agent SDK traces show token counts, but every so often a span has a duration and a model name and no tokens at all. Is my collector dropping fields?*

A missing count can be normal behavior. Spans from the Claude Agent SDK record token counts when the underlying API request returns usage data. A request that failed or was aborted may never return that data, so its span may omit the token counts. Durations, model names, and tool names work differently, since they are recorded on every span. Check whether the spans without counts belong to failed or aborted requests. Tracing is in beta, and span names and attributes may change between releases.